After a reorganization, the marketing department at a retailer is now called Brand Studio, and an operations engineer needs the matching group in Claude Enterprise to carry the new name. The Claude API's beta Update RBAC Group endpoint is the call that changes an RBAC Group's name:

```
POST /v1/organizations/rbac_groups/{rbac_group_id}
```

He puts the group's ID in place of `{rbac_group_id}`. Whether the rename is possible depends on where the group came from. A group provisioned by an identity provider has source type `"scim"`, and such groups cannot be modified via the API. Groups created via the API have source type `"direct"`. So the engineer should first establish the group's origin: if the company's identity provider provisioned it, this endpoint cannot rename it.